**Q: My e-signature connector is declared in `.mcp.json`, but the commercial-legal cold-start interview marked it ⚪ instead of ✓. Why?**

A declaration isn't enough to earn ✓. When probing integrations, the cold-start-interview skill in Anthropic's claude-for-legal repository tells Claude to report ✓ only if an MCP tool call actually succeeded. A connector that is configured but untested gets ⚪, together with a one-line how-to for confirming it. The skill forbids reporting ✓ from `.mcp.json` declarations alone, and gives its reason: doing so "misleads users into thinking something is wired up when it isn't."